Digital Gateway Powered by Claude is what KPMG introduced after integrating Anthropic's Claude into Digital Gateway, the platform that KPMG's tax business runs on. KPMG regards Digital Gateway as a market-leading platform for delivering its services. In an interview dated November 23, 2026, KPMG US Vice Chair Todd Lohr said the Claude-powered version brings frontier AI directly into how KPMG works and delivers for clients, "with greater intelligence, speed, and scale."